To pick out Office agent traces in a custom OpenTelemetry collector, match on the fixed value `office-agent`, which every span from the Claude Office add-in carries in the resource attribute `service.name`. The version string is no help for telling builds apart, since `service.version` stays fixed at `1.0.0`. The commit that a build came from is recorded in the third resource attribute, `git.sha`, which likewise appears on all spans.